**Response objects in the Anthropic Python SDK**

A call to `client.messages.create(...)` in the Anthropic Python SDK returns a message object, and that object is a Pydantic model. Two helpers convert it into ordinary data: `message.to_json()` serializes the model to JSON, and `message.to_dict()` produces a plain Python dict.

Besides the content of the reply, the object carries an identifier for the API request that produced it. The SDK fills the `_request_id` property from the `request-id` HTTP header, and every response object has it. A value looks like `req_018EeWyXxfu5pfWkrYcMdjWG`. Log this ID when you report a failure to Anthropic.

```python
import anthropic

client = anthropic.Anthropic()

message = client.messages.create(
    model="claude-opus-5-6",
    max_tokens=1024,
    messages=[{"role": "user", "content": "Hello"}],
)
print(message._request_id)   # req_018EeWyXxfu5pfWkrYcMdjWG
print(message.to_json())     # JSON serialization of the Pydantic model
print(message.to_dict())     # plain dict
```

Python programmers usually read a leading underscore as a sign that an attribute is private. That convention does not apply here: `_request_id` is a public property, and application code can read it directly.

The reply text lives in `message.content`, a list of blocks that each have a `type`. To read the assistant's words, select the first block whose type is `"text"` and supply an empty string for the case where there is none:

```python
text = next((b.text for b in message.content if b.type == "text"), "")
```